Four items in the client-side compaction instruction for Claude Fable 5.1 record the path of the work and its present state. The instruction is the prompt sent when a developer's own code summarizes a long Claude API conversation. Item (1) keeps problems that came up and how they were handled or resolved. Item (2) keeps options raised, tried, or set aside, with the reasons. Item (4) keeps what has been covered, settled, or completed so far. Item (5) keeps whatever is open, unresolved, promised, or expected next.